Back from a long leave, a docketing clerk at a boutique firm worries that something slipped past its due date while he was away. He runs `/ip-legal:portfolio --audit` from the ip-legal plugin in Anthropic's claude-for-legal repository and reads the deadline hygiene part first.

That check looks for three problems in the register of assets. The first is any deadline in `grace` status, meaning the original due date has passed and a grace period is running. Such a deadline costs a surcharge, but acting now avoids lapse. The second is any `lapsed` asset not marked `abandoned` or `cancelled`, which should either be revived or have its status updated. The third is any asset with no `next_deadlines` computed, which points to missing data or a jurisdiction the skill doesn't know. The audit output suggests filling in the data or marking the asset agent-managed.